`unvalidated()` gives field-by-field access to a Claude API response that didn't match its type. In the Anthropic Rust SDK (beta) it is called on the error inside `CallError::Decode`, the variant returned for such a mismatch. It takes the expected type as an argument and is unpacked with `if let Some(...)`. In the example, the ID is then read as `message.id()?`, whereas the success arm uses the field `message.id`.

```rust
match client.messages().create(params).await {
    Ok(message) => println!("{}", message.id),
    Err(CallError::Decode(error)) => {
        if let Some(message) = error.unvalidated::<Message>() {
            println!("{}", message.id()?);
        }
    }
    Err(error) => return Err(error.into()),
}
```